The dynamic workflows feature of Claude Managed Agents lets one job use more than one agent. It is declared in the agent config, the reusable definition of tools, skills, model and system prompt:

```yaml
multiagent: {type: "multiagent_20261001", workflows: {type: "enabled"}}
```

That entry goes together with a line in the system prompt stating which kinds of tasks call for a workflow run. The session, meaning the individual run of the agent, also needs a budget, since tokens are used by every agent in a workflow run.